`github_repository` is the resource through which Claude Managed Agents works with GitHub. The GitHub integration includes multi-repo mounting, which means that more than one repository can be mounted. It also includes token rotation. The identifier is written in lowercase with an underscore between the two words, and it names a resource with a defined shape.